Step 7 of the `supplier-quote-request` skill in Anthropic's Claude for Manufacturing plugin lists every element of a complete request-for-quote package that could not be located. Each entry says what the element is, why it matters, and where it should have come from. The skill calls this list its "most-used output" and requires entries specific enough to act on without further investigation. "Material spec missing" falls short; the entry should name the specification that the drawing's title block references and note that it is not in the library.